**`_meta` on `McpServerStatus` tools (TypeScript Agent SDK)**

`_meta` on a `tools` entry of `McpServerStatus` passes along part of the metadata an MCP server declared for that tool, and requires Agent SDK v0.3.280 or later. Only two keys get through: the `ui` object and the `ui/resourceUri` string, an older top-level spelling of `ui.resourceUri`. Claude Code withholds all other `_meta` keys. It sends `_meta` only when the `capabilities` array of the `system` message with subtype `init` lists `mcp_tool_ui_meta_v1`. Developers don't turn that capability on themselves.